Mei, a technical writer, added a fact-checking helper to her agent in a Python breakout of the Agent SDK workshop (anthropics/agent-sdk-workshop). Nothing crashed, but a warning appeared and the helper had nothing to check claims against. Her `config.py` listed the `verifier` sub-agent, a helper agent, without the tool category, or group of tools, that it depends on.

A sub-agent enabled without its required categories still runs but has nothing to work with, and the runner prints a warning when it detects this. Three sub-agents have requirements: `researcher` needs `knowledge` at minimum, `verifier` needs `knowledge`, and `procedure_runner` needs `ops`. The other three, `summarizer`, `classifier` and `writer`, need none. Mei's fix is to add the missing category:

```python
SUBAGENTS = ["verifier"]
TOOL_CATEGORIES = ["knowledge"]
```